Marcus, managing partner of a six-lawyer firm, is about to describe his organization for a set of legal assistant plugins. He worries that the form was built for corporations and will ask what products he sells.

The Company Profile template shared by all Claude for Legal plugins covers firms as well as companies. It opens with five fields:

```
**Practice setting:** [Solo/small firm | Midsize/large firm | In-house | Government/legal aid/clinic]
**Name:** [Company or firm name]
**Industry:** [What the company does / the firm's primary practice areas]
**What we sell / deliver:** [Products, services, who to — or "N/A, law firm"]
**Size:** [Employee count / lawyers / relevant headcount]
```

Marcus can put his primary practice areas under Industry, write "N/A, law firm" for what the organization sells or delivers, and give size as a count of lawyers.